Two developers at a fintech startup are working in the same repository on different features. One of them, Sofia, learns that their Claude Code sessions might land on the same company machine and worries that their edits will collide.

In a Claude Code self-hosted environment, sessions are handled by runners, long-lived processes on the organization's infrastructure that pick up sessions and start a Claude Code process for each one. A runner can serve more than one session, so Sofia's session and her colleague's may indeed share one. Each session, however, runs in its own checkout of the code. That separation keeps work isolated between developers and accounts. Sofia's changes live in her session's checkout, and her colleague's live in theirs, even when a single runner serves both.